**Getting the image digest for the proxy's Deployment**

The Kubernetes Deployment manifest names its image by a `sha256:` digest, which appears on the final line printed by `docker push`. Before pushing, the image is built with the Claude Code version that the `latest` channel reports, passed as the `CLAUDE_CODE_VERSION` build argument. On Arm nodes, the platform becomes `linux/arm64` and the Dockerfile uses `linux-arm64`. The build for the example self-hosted Agent Proxy image (public beta) is:

```bash
docker build --pull --no-cache --platform linux/amd64 \
  --build-arg CLAUDE_CODE_VERSION="$(curl -fsSL https://downloads.claude.ai/claude-code-releases/latest)" \
  -t <your-registry>/agent-proxy:latest .
```